Two questions belong in a supplier review as AI shortens the time it takes to exploit a vulnerability. Is the supplier scanning its own code? And what is it doing to prepare for accelerated exploit timelines? Asking both through third-party risk management holds vendors to the standard an organization sets for itself. This is the vendor recommendation that Anthropic makes in "Preparing your security program for AI-accelerated offense," its set of security recommendations published after the announcement of Project Glasswing.